**Q: We still have a service on Claude Haiku 4.5. Has it been shut off, or am I about to get paged?**

It hasn't been shut off. Claude Haiku 4.5, released October 15, 2025, carries the status "Active (legacy)": it is still available, but it is no longer the current Haiku model. Its retirement is set at not sooner than October 15, 2026. Read that date as the earliest point at which retirement can happen, not as a scheduled shutdown day.

The current Haiku model is Claude Haiku 5.5, and Anthropic suggests that developers on Haiku 4.5 consider migrating to it. Anthropic publishes a migration guide that covers what changes when moving from Claude Haiku 4.5 to Claude Haiku 5.5.